**GitHub URL skill references in `ant apply`**

A GitHub URL is a valid skill reference in files managed by `ant apply`, the `ant` CLI command (1.30.0 or later) that creates and updates Claude API resources from files. The URL takes this form:

```text
https://github.com/<owner>/<repo>/tree/<branch>/<dir>
```

`ant apply` downloads that directory and uploads it as the skill. The reference stays pinned to the resolved commit until you run the command with `--upgrade`. For a private repository, set `GITHUB_TOKEN`. Directories in Anthropic's open-source skills repository, `https://github.com/anthropics/skills`, can be referenced this way.